For notifications, an Enterprise organization that has Home in Claude goes on using Home. That condition accompanies a design for Team and Enterprise plans in which a notifications bell appears beside search among the items at the top of the page, and pages are grouped into collapsible sections. The design is the new Organization settings menu, which Anthropic announced on Dec 10, 2026.